Kenji is writing a one-page safety briefing for a procurement team that has begun using Claude inside PowerPoint. His first draft warns only about email attachments from strangers, and he wonders whether everyday files belong on the list too.

They do. For Claude for PowerPoint, the external files that can carry prompt injections include downloaded templates, vendor files, collaborative documents, and data imports. A prompt injection is an instruction hidden in a file that tries to trick Claude into taking an unintended action. The risk has been observed: testing has identified scenarios in which the add-in, when allowed to act without verification, can be manipulated to extract sensitive information, modify critical data, or perform destructive actions. Kenji's briefing should name all four file types, since his colleagues handle vendor files daily, and should tell them to use the add-in only with files they trust.